**Q: I came across something called "EDEN by Basecamp Research" in the Claude marketplace. What is it for?**

EDEN by Basecamp Research is a connector for work against drug-resistant pathogens. With it, Claude can help with two jobs: designing antibiotics and prioritising vaccine targets. Both rely on EDEN, the biological foundation model built by Basecamp Research. The marketplace listing summarises the connector this way: "Design antibiotics and prioritise vaccine targets against drug-resistant pathogens using EDEN, Basecamp Research's biological foundation model". The listing has an "Add to Claude" button, and it carries one explicit condition: the connector is for research use only.